Paging through results works differently depending on which Zoom query surface is in use, and forum threads show people mixing the two mechanisms up. GraphQL relies on "cursor" pagination, while REST uses `next_page_token`. Treating one as if it were the other is listed as a pitfall in the GraphQL guidance of the partner-built Zoom plugin for Claude, specifically in the file `graphql-queries.md` of its `rest-api` skill in anthropics/knowledge-work-plugins.